**Restricting who can reach an app**

To limit access to an app, a developer can require visitors to sign in with Google or Microsoft, or can admit only addresses on an IP allowlist (a set of permitted IP addresses). Either control can be requested from Claude in plain words, for any app, according to the Claude marketplace listing of the plugin that provides it. That plugin is ngrok.